A workflow, in an app built with the Claude API, is a series of calls to Claude meant to solve a specific problem through a predetermined series of steps. The developer decides those steps in advance and writes them out in code. One example turns an image of a metal part into a 3D model by describing the object, modeling it, rendering it and grading the rendering.